A developer on review duty has noticed a regression that the automated compatibility check let through, and he is unsure what to ask the author for beyond the fix. REVIEW.md in the anthropics/terraform-provider-anthropic repository spells it out. When CI's `breaking-changes` job, which compares how Terraform treats the same configurations and state under the base and the head, has missed a break, the reviewer asks for the check to be added to `tools/tfcompat`. The request includes a row in its mutation table, which lives in `tfcompattest/toy_test.go`, showing that the class of break is now caught. The work may land in the same pull request or in a follow-up. The fix counts as incomplete until the tool catches the break. If the class happens while talking to the API, he asks for a provider test instead.